To have Claude look at a desktop and then click and type its way through a task on its own, you need screenshot capture together with mouse and keyboard control. On Claude Platform those capabilities come from the computer use tool, an Anthropic-defined client toolset whose type is `computer_toolset_20260801`. Being a client toolset, it relies on your application to run the actions. Claude Managed Agents doesn't currently have it.